**Q: We serve a customer who keeps their own bucket. I figured Anthropic would alert them if a Safety Case comes up, or we'd just answer it ourselves. Right?**

Both assumptions are wrong. With Enterprise Frontier Safeguards (EFS) on Claude Platform, a customer who holds their own bucket gets no notification from Anthropic about a Safety Case, which is an EFS item that calls for the customer's response. Your company also can't respond on their behalf.

The customer handles two jobs. They set up alerts for new files, and they reply to the Safety Case with a response file. On Google Cloud Storage, that happens in the customer's own folders. Tell them this during setup, since the response period lasts 7 days.